**MCPB CLI**

The MCPB CLI is the command-line tool for building an MCP Bundle, the `.mcpb` archive that installs a local MCP server in Claude Desktop. It is installed with npm:

```bash
npm install -g @anthropic-ai/mcpb
```

The `init` command generates the manifest, `manifest.json`:

```bash
mcpb init
```

The `pack` command packs the bundle into a `.mcpb` file:

```bash
mcpb pack
```